**Options are ready. How do I actually start the agent and read its reply in the Python Claude Agent SDK? I expected `query()` to be the whole story.**

Sending and receiving are separate steps. Open a `ClaudeSDKClient` as an async context manager with your `ClaudeAgentOptions` object, send the prompt with `client.query()`, and then loop over `client.receive_response()`.

```python
from claude_agent_sdk import ClaudeSDKClient, ClaudeAgentOptions

options = ClaudeAgentOptions(model="claude-sonnet-4-6")

async with ClaudeSDKClient(options=options) as client:
    await client.query("Do the thing")
    async for message in client.receive_response():
        # handle AssistantMessage, UserMessage, ResultMessage
        ...
```

All three calls use async syntax: `async with` for the client, `await` for the prompt and `async for` for the messages. Inside the loop, your code handles `AssistantMessage`, `UserMessage` and `ResultMessage` objects.